Connections that go outbound only, traffic encrypted from end to end, and validation of IP addresses are the protections a team gets by default from MCP tunnels, a research preview feature of Claude Platform. Configuration and operation remain with the team running the deployment, and its choices there, such as allowed IP ranges and credential rotation, help determine the overall security of the tunnel stack.